**The OpenSciEd copyright rule in `k12-lesson-differentiation`**

The science reference file of the `k12-lesson-differentiation` skill, in Anthropic's GitHub repository anthropics/k12-teacher-skills, includes a copyright rule about the OpenSciEd curriculum, abbreviated OSE. It tells Claude: "do NOT reproduce OpenSciEd (OSE) student-facing text verbatim." The rule names three kinds of text drawn from OSE materials that it covers: investigation instructions, phenomenon descriptions and CER prompts, where CER stands for Claim, Evidence, Reasoning.